Should an application overwrite its earlier "still running" answer once the real outcome of a slow custom tool is known? With async tools on the Messages API, supported on Claude Opus 4.8 and newer models, it appends instead. The block with `status: "running"` remains in the `user` message directly after the call, and the outcome goes in a later `user` message under the same `tool_use_id`. The conversation ends up with both blocks in `messages`: the running result early on and the final result further down.